Embedding a Zoom meeting in a native Android app can involve working with the default meeting interface or a custom one, handling authentication with PKCE together with SDK auth, building the flows that join or start a meeting, and integrating the Zoom Meeting SDK API. All four of these topics fall within the stated scope of one skill in the partner-built Zoom plugin for Claude, published in Anthropic's `anthropics/knowledge-work-plugins` repository. That skill is `zoom-meeting-sdk-android`.